**Workload authorization grants leave MCP token validation unchanged**

Workload authorization grants are short-lived JWTs that Anthropic sends to an OAuth authorization server so that agents in Claude Managed Agents can get access tokens under their own identity. The feature is in beta and available by request. The authorization server verifies the grant and returns an access token. At the MCP server, that access token is validated the same way as any other one, with no special handling for having come from a grant.